To save a network call, Tomás wants his Model Context Protocol (MCP) client to send the user's answers inside the same request that checks on a long video-rendering job. A colleague asks what happens when that request times out and is retried.

Earlier drafts of the MCP Tasks Extension (SEP-2663, created 2026-04-27) allowed exactly this: the polling method `tasks/get` could carry `inputResponses`, the client's answers to the server's requests. The idea was dropped for three reasons. A retried `tasks/get` could submit the responses again, so the read was not idempotent. The read path would have to share the write's eventual-consistency model. Intermediaries would also find it harder to cache or deduplicate reads.

Tomás therefore submits answers with `tasks/update` and checks state with `tasks/get`. The SEP is Final and preserved as history; later protocol changes appear only in the current specification.